**I assumed `.build()` is always the last call on a builder. Do the budget and async tools settings for a Claude Managed Agents session go before it in the Rust SDK?**

No, they go after it. With `SessionCreateParams` in the Rust SDK (Managed Agents is under `client.beta()`), the builder stage takes the IDs of an existing agent and an existing environment. You call `.build()`, then chain settings such as `.async_tools(...)` and `.budget(...)` onto the result:

```rust
use anthropic::types::beta::sessions::{
    BetaManagedAgentsBudget, BetaManagedAgentsSessionAsyncToolsParams, SessionCreateParams,
};
use anthropic::types::beta::{BetaCurrency, BetaMonetaryAmount};

let cap = BetaMonetaryAmount::builder().amount("2500").currency(BetaCurrency::Usd).build(); // cents: $25.00
let params = SessionCreateParams::builder()
    .agent(&agent_id)
    .environment_id(&environment_id)
    .build()
    .async_tools(BetaManagedAgentsSessionAsyncToolsParams::enabled())
    .budget(BetaManagedAgentsBudget::limit(cap));
```

Here `agent_id` and `environment_id` refer to resources you created earlier. Agents are persistent, so create one once and reference it by ID when starting sessions.